The CrowdStrike Falcon Fusion plugin's Claude marketplace listing shows an example prompt for building a Falcon Fusion workflow. The requested workflow triggers from a Falcon Next-Gen SIEM detection and hydrates it with an event query to get the detection's full details. If a user, host, domain, URL, file indicator or IP indicator is found, each is enriched in parallel using HTTP calls to VirusTotal or DomainTools. An LLM completion action summarizes the enrichment across all the threat intelligence providers, and the workflow then sends an email formatted in HTML.